**Q: Zoom RTMS client setup: which package, which credentials?**

A: The AI Companion Integration guide in the partner-built Zoom plugin for Claude (anthropics/knowledge-work-plugins) imports `RTMSClient` from the `@zoom/rtms` package. RTMS is the SDK that the guide recommends for streaming Zoom transcripts live. The constructor takes three values, `clientId`, `clientSecret` and `secretToken`, and the example reads them from the environment variables `ZOOM_CLIENT_ID`, `ZOOM_CLIENT_SECRET` and `ZOOM_SECRET_TOKEN`:

```javascript
import { RTMSClient } from "@zoom/rtms";

const client = new RTMSClient({
  clientId: process.env.ZOOM_CLIENT_ID,
  clientSecret: process.env.ZOOM_CLIENT_SECRET,
  secretToken: process.env.ZOOM_SECRET_TOKEN
});
```

Credentials are only part of the setup, since real-time access also requires RTMS approval from Zoom.